**Can Supersql join a CSV with a JSON file and hand me the result in a different format?**

Those tasks are what the `supersql-data-files` skill covers. It belongs to the Supersql plugin in the Claude marketplace and handles querying CSV, Excel, Parquet and JSON files in SQL. The skill's description lists five things: adding a file, seeing its columns, answering a question from it, joining two files, and getting the result as another kind of file. Both CSV and JSON are among its four file types, and joining and changing the output format are both on that list.